Once a document is hosted, it still has to be edited and kept organized. For editing, the relevant tool names are `get_doc_html`, `patch_doc` and `patch_doc_batch`. For managing documents, the names are `list_docs`, `rename_doc`, `duplicate_doc`, `delete_doc` and `update_doc_settings`. These eight tools are part of Docfarm, a plugin in the Claude marketplace for hosting, sharing, tracking and collaborating on content built with AI.